**`audioOption.connect` in the Zoom Video SDK Windows samples**

`sessionContext.audioOption.connect` was set to `true` in the Win32 sample and the C++/CLI Wrapper, and the Zoom plugin's production quality review of the Zoom Video SDK Windows samples flagged this as an audio connection timing issue. The review's fix, which it says follows the Zoom docs, sets the option to `false` and then calls `startAudio()` in the `onSessionJoin` callback.

```cpp
sessionContext.audioOption.connect = false;

void CustomZoomDelegate::onSessionJoin() {
    if (m_pManager) {
        IZoomVideoSDKAudioHelper* audioHelper = m_pManager->GetSDK()->getAudioHelper();
        audioHelper->startAudio();
    }
}
```